A researcher running an autonomous agent wants it to reach one website and nothing else, including over connections that are not ordinary web requests.

Network access in Anthropic Sandbox Runtime (`srt`) is allow-only. All network access is denied by default, domains must be explicitly allowed, and an empty `allowedDomains` list means no network access. She names the permitted domain in `~/.srt-settings.json`:

```json
{
  "network": {
    "allowedDomains": ["anthropic.com"],
    "deniedDomains": []
  }
}
```

Enforcement happens in proxy servers running on the host, through which the sandboxed process's traffic is routed. An HTTP proxy mediates HTTP/HTTPS, and a SOCKS5 proxy mediates other TCP traffic. These proxies enforce the domain allowlists and denylists, so her rules cover the agent's non-web TCP connections as well as its web requests.